**Scenario: one administrator prepares CMEK for Claude Models on Google Cloud (Anthropic managed)**

Marguerite's team uses Claude Models on Google Cloud (Anthropic managed), one of three products, along with Claude Platform and Claude Enterprise, that accept a customer-managed encryption key (CMEK) from Google Cloud KMS. Her job is to create the key, give Anthropic access to it, and put it to use.

Her first check is authority. On Claude Platform the task needs an Organization Admin, and on Claude Enterprise an Owner or Primary Owner. For her product the `roles/claude.admin` IAM role stands in for Organization Admin, while the remaining Claude Platform prerequisites and the product-neutral ones still apply. She reaches the Claude Console by opening it from Google Cloud.

Because she will create the key herself, she needs the Anthropic organization ID. The Organization page in Claude Console settings shows it, and she keeps only the UUID, without `org_`. (In claude.ai the ID is under **Organization settings**, on the **Organization and access** page.)

In Google Cloud, she confirms that the Cloud KMS API is on and that she holds `roles/cloudkms.admin` or an equivalent that allows creating key rings and keys and setting their IAM policy.

She opens a key ring, which may be new or existing, clicks **Create key**, names the key, and selects:

- Protection level: HSM
- Key material: Generated key
- Purpose: Symmetric encrypt/decrypt
- Algorithm: Google symmetric key

Before clicking **Create**, she adds the label `anthropic-org-<ORGANIZATION_UUID>` = `true`, with the ID in lowercase.

Had she preferred help, this Claude Code prompt starts the same setup:

```text
/claude-api help me configure a customer-managed encryption key with Google Cloud KMS
```